Finance has told Hannah, who handles demand generation for a payroll provider, to trim her LinkedIn ad budget. Her buyers are senior finance staff, and she suspects that some money goes to the wrong people and some goes to ads that produce nothing. She wants evidence before choosing what to cut.

In the LinkedIn Ads Skills by PaidSync.ai plugin for Claude, `linkedin-wasted-spend` finds where a LinkedIn ad account spends without return. One kind of waste it looks for is campaigns and ads that have cost but no leads or conversions. Another is spend on job titles, seniorities and companies outside the ideal buyer. These match Hannah's two suspicions.

She can supply her Campaign Manager exports or work live through the bundled PaidSync connector, and the listing states that the skills ask for her approval before any change.